Retired engineer Margaret keeps a calendar reminder to buy her Claude subscription again before it runs out, since she doesn't want a gap while working on a family history. She also wants to know whether she can stop once the book is finished.

The reminder isn't needed on the Claude Max plan, the paid plan for individual consumers with 5x and 20x usage tiers. By default, a Max subscription is set to renew automatically at the end of each billing period, which keeps access to Max features uninterrupted.

Margaret can cancel her paid plan at any time if she chooses not to continue. Because renewal is automatic by default, canceling is the step she takes when the project ends.